A developer at a veterinary clinic chain has a Claude-powered assistant that answers pet owners' questions after hours. Before a prompt rewrite, she has a coding agent generate forty test questions and a scoring rubric overnight. The score comes back, and the clinic manager who approves releases shrugs: he has never seen the questions.

What she built is an eval, meaning a set of input examples, a way to run the app on each, and a way to grade each output. An eval for a Claude application needs two sign-offs from the person who will rely on it. The first covers the inputs: are these the cases that matter? The second covers the grading method: does it measure the right thing? Plausible inputs and a sensible-looking rubric without that review yield an eval nobody trusts, so she pauses and shows the manager both.